A drone-mapping company keeps a hand-edited spreadsheet of identifiers for the extensions Claude uses in Slack, and the Go service that reads it keeps hitting typos.

Those extensions are plugins, and the service writes them to a Bundle, the configuration attached to Slack channels or workspaces, through the Claude Tag API (beta, Claude Enterprise organizations only). The Plugins API can replace the spreadsheet: it returns the organization's plugin IDs as a paginated list, so the service should read every page. Organizations that have HIPAA readiness enabled can't use the Plugins API.

The IDs go in the Bundle's plugin field, whose name depends on the SDK language:

| Context | Field |
| --- | --- |
| JSON body | `plugin_ids` |
| Go | `PluginIDs` |
| Java | `pluginIds` |
| C# | `PluginIds` |
| PHP | `pluginIDs` |

An ID from the list must still meet the conditions for adding plugins.